Which versions on a plugin could have come from an upload whose result you never saw? In Claude Platform's Plugins API, they are the ones added after the point where you started. List the plugin's versions to find them. Creation time since your first attempt can mark that point if you noted nothing beforehand. The primary marker is one you save ahead of the Create a version request: the plugin's `latest_version_id`, against which newer versions stand out.